**Test plan: clearing fields through a session-launch wrapper**

Scope: a Python wrapper around `client.beta.sessions.create()` in Claude Managed Agents. The wrapper builds an `agent_with_overrides` object, which changes parts of a stored agent's configuration for one session. Clearing is expressed as `null` (Python `None`) or, for list fields, `[]`.

**Case 1: new model, no prompt.** Expected result: a session on `claude-opus-5-6` with the system prompt removed.

```python
session = client.beta.sessions.create(
    agent={
        "type": "agent_with_overrides",
        "id": agent.id,
        "model": "claude-opus-5-6",
        "system": None,
    },
    environment_id=environment_id,
)
```

**Case 2: `"skills": []`.** Expected result: success. Like `system`, `skills` can be cleared without conditions.

**Case 3: `"model": None`.** Expected result: 400 with `agent_model_required`. A session always needs a model, so this field can be replaced or inherited but never emptied.

**Case 4: `"tools": []` on an agent that has skills.** Expected result: 400. Skills require the `read` tool, and the check looks at the effective `skills`, meaning the list the session ends up with. Run the case twice: once with skills inherited from the agent, and once with skills supplied in the override.

**Case 5: `"mcp_servers": []` alone, on an agent whose tools include an `mcp_toolset` for one of its servers.** Expected result: 400, because the inherited toolset would point at a removed server.

**Case 6: `"mcp_servers": []` plus a `tools` list with those `mcp_toolset` entries taken out.** Expected result: success, since both changes arrive in one request.